**SIGTERM, then at least 30 s**

SIGTERM is the signal to send when stopping a self-hosted Claude Managed Agents worker gracefully, followed by a wait of at least 30 s before any hard kill. The signal alone isn't enough. `EnvironmentWorker`, in the Python, TypeScript and Go SDKs, installs no signal handlers, so the application has to turn SIGTERM and SIGINT into cancellation itself. Once cancelled, the worker uploads changed memory store files and removes their directories; a worker that is killed loses unsynced memory edits.